# Handover note: the documentation bot's MCP request

You are inheriting a small service that calls the Claude Messages API with the MCP connector, the beta feature that connects to remote Model Context Protocol (MCP) servers without a separate client. I left one job unfinished.

The service still sends the beta header `mcp-client-2025-04-04`. That version is deprecated, and code using it should move to `mcp-client-2025-11-20`. You can recognize the old format by tool settings nested in the server definition:

```json
{
  "type": "url",
  "url": "https://mcp.example.com/sse",
  "name": "example-mcp",
  "authorization_token": "YOUR_TOKEN",
  "tool_configuration": {
    "enabled": true,
    "allowed_tools": ["tool1", "tool2"]
  }
}
```

The edit to that entry is small. Delete `tool_configuration` and leave `type`, `url`, `name` and `authorization_token` untouched. Then add an MCPToolset, an object with `"type": "mcp_toolset"`, to the request's `tools` array.

Be careful with the shortest form of that object:

```json
{"type": "mcp_toolset", "mcp_server_name": "example-mcp"}
```

Leaving out both `default_config` and `configs` makes all of the server's tools available. That form is the right replacement only for a server that never had `tool_configuration`. Ours limits Claude to two tools, so set `default_config.enabled` to `false` and enable `tool1` and `tool2` in `configs`.

A beta header is still required afterward. We have not settled where the service will be hosted, and `mcp-client-2025-11-20` does not constrain that choice. Like `mcp-client-2026-11-21`, it is accepted on the Claude API, Claude Platform on AWS, Claude Models on Google Cloud (Anthropic managed), and Microsoft Foundry.